Kofi manages contracts for a diagnostics lab and has several revisions of the Business Associate Agreement (BAA) in his folder. He needs to work out which one an administrator accepted when turning on the unified HIPAA configuration, the setup that extends the HIPAA configuration to unified Claude, Claude Code cloud sessions and other cloud features.

Two optional fields in the Compliance API identify the agreement. On the `org_hipaa_full_configuration_enabled` activity returned by `GET /v1/compliance/activities`, `baa_version_label` gives the accepted BAA's version label, such as "2026-05-06", and `baa_content_hash` gives its SHA-256 digest in hex.

Both fields are absent when no agreement was accepted at that step. One example is when Anthropic enabled the configuration. If Kofi finds them missing, the activity's `reason` field shows whether an administrator (`"admin_opt_in"`) or Anthropic (`"enabled_by_anthropic"`) enabled it, unless it reads `"unspecified"`.